**The `error` field of Claude Code's `PostToolUseFailure` hook**

The `error` string given to a `PostToolUseFailure` hook is generally the same text Claude receives as the failed tool's result. Its format changes with the tool and with the kind of failure. Hook logic should therefore be keyed on three things: `tool_name`, `is_interrupt`, and the `Exit code N` first line. The remainder of the string is display text, not a stable format.